**Why automatic skill suggestions need a Stop hook**

Getting community skill suggestions from inside other claude-for-legal plugins takes extra setup. Every sibling plugin involved has to declare its own Stop hook that calls the suggesting skill, and Anthropic's repository does not wire those hooks by default. Where the hooks are absent, direct invocation by the user is the way to run it. The skill these hooks would call is related-skills-surfacer, `/related-skills-surfacer`, which ships in the legal-builder-hub plugin and surfaces related community skills after a task.